The difference between Microsoft Foundry's two on-demand compaction lists is ten models. Each is listed on Microsoft Foundry (hosted on Anthropic) and missing from Microsoft Foundry (hosted on Azure): Claude Fable 5.2, Claude Fable 5.1, Claude Fable 5, Claude Mythos 5.2, Claude Mythos 5.1, Claude Mythos 5, Claude Opus 5.6, Claude Opus 4.7, Claude Opus 4.6 and Claude Sonnet 4.6. On-demand compaction is the Messages API beta that lets an application request a conversation summary from Claude with the `compaction` parameter.